Marco runs operations for a chain of bike shops. He asked Claude for a weekly inventory report in a direct message (DM), and his colleague Dana noticed that it counted a closed store. Dana told Marco, Marco retyped her comment to Claude, and a detail got lost along the way.

Claude Tag removes the relay if Marco makes the request in a public channel. There, Claude has access to the team's tools, and anyone in the channel can shape Claude through that channel's instructions and corrections. Dana replies in the thread herself, saying that the Elm Street store closed and should be left out, and Claude takes the correction. A colleague steering the work directly is the part that a DM cannot do, because the thread in a public channel is open to the whole team.